# How to plan the administration of Claude Desktop on 3P

Claude Desktop on third-party (3P) is the Claude Desktop mode whose inference runs through a provider you configure. Four decisions cover its administration.

**1. Pick a channel.** The product is administered from the web-based admin console. MDM (mobile device management) or a bootstrap server can also configure it.

**2. Set up access.** With the Enterprise Admin Console, go to **Organization settings** on claude.ai to add users and groups, connect single sign-on and SCIM, assign administrator roles, and set permission policies per group. If you deploy through MDM or a bootstrap server, manage access through that channel.

**3. Review the available controls.**

- Connection and updates: endpoint or gateway configuration, auto-updates
- Extensions: distribution of skills, hooks and plugins, skill scanning, an MCP (Model Context Protocol) server allowlist
- What users see: a status line, an organization announcement, feature toggles, ready-made projects, incognito chats
- Access and limits: user management via UI, RBAC (role-based access control), per-user usage caps
- Retention: data retention policies

**4. Decide on monitoring and telemetry.** OpenTelemetry export to your own collector achieves many of the capabilities of the Compliance API and Analytics API. An organization managed from the Enterprise Admin Console can also switch on the Compliance API and read administrator activity from its Activity Feed.

Product telemetry is a different matter. Crash reports and product analytics go to Anthropic by default, without any prompt or response content. You can turn this off fully through managed configuration. Data handling at the inference endpoint depends on the provider you chose.